# How to follow LTI activity with the Compliance API

The Compliance API activity feed, `GET /v1/compliance/activities`, has activity types for LTI platform integrations and for LTI launches. These steps collect them and read them correctly.

**1. Request the four types.**

```
GET /v1/compliance/activities?activity_types[]=lti_platform_created&activity_types[]=lti_platform_updated&activity_types[]=lti_launch_initiated&activity_types[]=lti_launch_success
```

Keep paging until `has_more` is `false`, because a short page does not mean that the results have ended.

**2. Separate configuration from launches.** The two `lti_platform_*` types describe configuration: Anthropic staff created (`lti_platform_created`) or updated (`lti_platform_updated`) an LTI platform integration on an organization's behalf. The two `lti_launch_*` types describe launches: `lti_launch_initiated` is written when a launch was initiated, and `lti_launch_success` is written when a launch completed successfully.

**3. Group configuration events by platform.** Use `lti_platform_id` as the key. It is the platform's UUID, and it is always present on both the created and the updated activity.

**4. Take the issuer URL where it is guaranteed.** Every `lti_platform_created` activity includes `lti_platform_issuer`, the platform issuer URL. An `lti_platform_updated` activity may leave that field out or set it to null, so check for a value before using it.

**5. Read who, when and where from the common fields.** All four objects follow the pattern of other activities in the feed, such as `UserLoggedOut`. The `actor` is required and comes in several forms, among them `APIActor`, `UserActor` and `UnauthenticatedUserActor`. The `type` field names the activity. Both `id` and `created_at` are optional, while `organization_id` and `organization_uuid` are optional and can also be null.